Claude.ai and Claude Code are the two ways of working with Claude on integrations described in Anthropic's article "How to integrate APIs seamlessly" (October 27, 2025). The article presents Claude.ai as a free web interface, accessible from any browser, desktop or mobile device, where a developer can paste API specifications and explore authentication flows. It presents Claude Code as an agentic terminal tool that analyzes entire codebases, generates clients with error handling, and implements authentication flows that match existing patterns.